Needing a response longer than the 128K tokens that Claude Mythos 5 allows on the synchronous Messages API raises the question of a higher limit. A 300k-token ceiling exists in beta for batch requests, but Claude Mythos 5 is not one of the named models. Those are Claude Haiku 5.5, Sonnet 4.6, Sonnet 5, Sonnet 5.5, Opus 4.6, Opus 4.7, Opus 4.8, Opus 5 and Opus 5.5. On the Message Batches API, the header that enables it is `output-300k-2026-03-24`.